**Matching on `session_thread_id` to retire subagent calls (Managed Agents, Python)**

`session_thread_id` is carried by Claude Managed Agents tool-use events and by thread status events. The reference loop passes it to `drop_thread`, which deletes that thread's pending calls:

```python
case "session.thread_status_idle":
    if event.stop_reason.type != "requires_action":
        drop_thread(event.session_thread_id)
case "session.thread_status_terminated":
    drop_thread(event.session_thread_id)
```

An idle thread with `requires_action` keeps its calls. The step is needed because the stream can show only the thread's status when the server closes a subagent's call. The loop uses the beta API, Python 3.11+ and `anthropic` 2.19.0+.